A property manager's automation tool can make HTTP calls with custom headers but has no way to compute an AWS request signature. The developer wants it to draft maintenance notices with Claude in Amazon Bedrock and is considering a proxy server whose only job would be signing.

A bearer token removes the need for that proxy. It lets software call the `bedrock-mantle` endpoint without signing requests with AWS credentials, and software that cannot sign is its intended use. In AWS's own materials the token is called an Amazon Bedrock API key. The tool sends it in the `x-api-key` header or as `Authorization: Bearer <token>`.

This path ranks last among the three available, behind a Bedrock service role and IAM assumed roles, since AWS advises signing with temporary AWS credentials whenever possible. Applications able to sign should use one of those paths.